**Which Tokio features do I switch on for Anthropic's Rust SDK?**

Two of them: `macros` and `rt-multi-thread`. Tokio is the async runtime that the Anthropic Rust SDK's setup pairs with the `anthropic` crate, and the whole installation comes down to these commands:

```bash
cargo add anthropic
cargo add tokio --features macros,rt-multi-thread
```

Check your compiler as well, since the SDK requires Rust 1.94.1 or later. That number is the floor. The code samples Anthropic publishes for the SDK are written for the latest stable Rust version, which is worth remembering when you paste one into a project on an older toolchain. The SDK itself is in beta, so a minor release before 1.0 can bring breaking changes.